Guests at a boutique hotel get replies drafted by Claude from a small set of instruction files. The developer expected Claude to read the booking rules first, yet it starts with the tone guide. It also skips the cancellation policy, which is mentioned once in the middle of a long paragraph.

These files form an Agent Skill on Claude Platform, meaning a `SKILL.md` with main instructions and additional files that Claude reads only as needed. Each symptom suggests its own cause. A reading order that the author didn't anticipate might mean the Skill's structure is less intuitive than the author believed, so the layout of the hotel's files deserves another look. A reference that Claude fails to follow might need to be more explicit or prominent. Here the developer can give the pointer its own line in `SKILL.md`: "For cancellations, see `reference/cancellations.md`."